# Code review: a setup script that installs a Claude Code plugin

The script under review installs a Claude Code plugin from a marketplace (a plugin catalog) kept in a private GitLab repository:

```bash
export GIT_ASKPASS=./scripts/askpass.sh
claude plugin install deploy-helper@your-marketplace \
  --marketplace https://gitlab.example.com/your-group/your-marketplace.git \
  --scope project
```

**Drop the suffix.** When `--marketplace` names the source, the plugin name goes by itself. Write `deploy-helper`, not `deploy-helper@your-marketplace`. The git URL is fine, because the option takes the same source forms as `/plugin marketplace add`.

**The askpass line won't supply a credential.** Claude Code clones a private marketplace with the git credentials already on the machine and never prompts. Over HTTPS, git's prompts and askpass programs are off, including one set in `GIT_ASKPASS`, so the clone fails if git would have to ask. Credential helpers do apply, for example the macOS Keychain, `git-credential-store`, or access set up with `gh auth login`. Set up a helper before this step.

**State the version.** The shell form of `--marketplace` requires Claude Code v2.1.292 or later. It adds the marketplace with no confirmation step.

**Expect the marketplace in user settings.** A new marketplace is declared in your user settings even though the script passes `--scope project`. The terminal shows `Added marketplace: <name> (declared in user settings)` and then the install proceeds. The add is subject to the same organization policy checks as `claude plugin marketplace add`. If a marketplace from that source was already added, the command reuses it.

Revised script:

```bash
claude plugin install deploy-helper \
  --marketplace https://gitlab.example.com/your-group/your-marketplace.git \
  --scope project
```